**Q: My plugin's skill generates a long file. I figure a judge model reading the whole thing is the most thorough way to grade it in `claude plugin eval`, right?**

For long output, a `regex` grader over the file's contents is the better choice. In Claude Code's `claude plugin eval`, an `llm` grader asks a judge model for a verdict, and that verdict can differ between runs, more so as the text gets longer. A large generated file is therefore where an `llm` grader is least steady. A `regex` grader checks the whole file the same way every time. It is also computed from the run's files and costs nothing, while an `llm` grader adds a model call to the run's cost. Save `llm` graders for short outputs, with rubrics written as concrete PASS and FAIL conditions.